**Q: No "API credits" section anywhere in my claude.ai billing settings. Bug?**

It may be working as intended, because subscribers who aren't eligible for the monthly Claude API credits don't see them in their settings page.

Check the eligibility rules first. The plan must be Max, Ultra, or Team (Free, Pro, and Enterprise don't qualify), it must be active and in good standing, and new subscribers need 7 days on an eligible plan. Confirm you're on the right page too: **Settings > Billing** for Max or Ultra, **Organization settings > Billing** for Team. If you believe you qualify and the API credits still don't appear, contact support.